The data-visualization skill of Anthropic's Data Analyst plugin treats baselines differently for bars and lines. Bar charts start at zero, and the skill marks this rule "Always", explaining that "A bar from 95 to 100 exaggerates a 5% difference". Line charts can have non-zero baselines, on the condition that the range of variation is meaningful.